A QA engineer testing a live-auction app wants to walk around the office with an Android phone, free of cables. She paired the phone with her computer, yet it still does not appear as connected.

Pairing is only half of the setup. According to the Flutter troubleshooting guide for the Zoom Video SDK in the Zoom plugin for Claude (in Anthropic's knowledge-work-plugins repository), wireless debugging with ADB, the Android Debug Bridge, requires completing both steps: `adb pair` and then `adb connect`. She has done the first, so `adb connect` comes next.

If the connection later drops, the guide says to rerun the connect command and verify the result:

```bash
adb connect <ip:connect-port>
adb devices -l
```

The placeholder `<ip:connect-port>` stands for the phone's IP address and its connect port. The second command shows whether the phone is listed again.